**Checklist wanted: top-level keys of the Field monitor deployment YAML?**

Seven keys sit at the top level of `deployment-weekly-field-digest.yaml`, the deployment file in the Field monitor quickstart for Claude Managed Agents. In file order:

1. `name` is `Weekly field digest`.
2. `agent` is `"./agent.md"`, the agent definition.
3. `environment_id` is `"./environment.yaml"`.
4. `vault_ids` is an empty list, `[]`.
5. `initial_events` holds one `user.message` that asks for this week's digest.
6. `schedule` holds a cron timetable for Mondays at 9:00 in `America/Los_Angeles`.
7. `budget` holds a spending limit of `amount: "500"` in `USD`, which is $5 because the amount is in cents.

The model, tools and MCP server are not among these keys. They are set in the frontmatter of `agent.md`.